At a marketing agency, Oskar generates labels for client buckets by joining the client, campaign, team and a long description. Some results run past 300 characters. He also wonders whether the same request could point the storage at a different region.

The request in question is Update External Storage, a beta endpoint of the Claude API at `POST /v1/organizations/external_storage/{external_storage_id}`. External Storage is a bucket in the organization's own cloud account that Anthropic writes inference data to. The endpoint has exactly one body parameter, `display_name`, a human-friendly name. It takes either a string of 1 to 255 characters or null, which clears the name.

Oskar therefore needs to keep each label within 255 characters, and the body has no parameter for changing a region. A valid body looks like this:

```json
{"display_name": "Northwind spring campaign"}
```